Before sending a repair prompt to Claude Code, an administrator can check its wording. When risk detection flags an agent in Claude Managed Agents, the prompt is available under the heading **Fix with Claude Code**. Reading it in full takes a click on **Show full prompt**. Once the administrator is ready to hand it over to Claude Code, the control to use is **Open in**.